**Q: I was away in early December 2026. I heard Claude Code got something new for hooking up MCP servers to claude.ai. What was announced?**

A: The claude.com changelog entry dated Dec 3, 2026, titled "Add connectors from your terminal", announced that people on paid plans can add a remote MCP server to their claude.ai account directly from the terminal in Claude Code. A remote MCP server here is one reached at an https:// address, and once it is added to your account it is called a connector. The command is `claude mcp add --web`, run with a name and the server's address. The changelog lists the entry under the Plugins feature and the CLI surface.